**I saw something called Exa while browsing Claude add-ons. What is it, and can I actually use it with Claude?**

Yes, you can. Exa is a connector listed in the Claude marketplace on claude.com, and its page carries an "Add to Claude" link for adding it. The listing sums it up in a single line: "Web Search + Code Docs Search." That tagline names the two jobs the connector covers. One is searching the web, and the other is searching code examples and documentation. In its longer description, the marketplace page refers to the product as Exa MCP, so both names point to the same connector.